**The Allium plugin for Claude: scope and contents**

Allium is a plugin in the Claude marketplace for working with blockchain data. Its listing says that it queries data across 135+ chains and names three kinds of work: searching schemas, running SQL, and building Explorer queries, charts and dashboards. A schema here is the layout of Allium's tables and columns, and Allium Explorer is where those queries, charts and dashboards are built.

The listing groups the plugin's contents into three sets. The first set has six named components:

- allium-investigation
- bridge-analysis
- dashboard-design
- data-matching
- dex-analysis
- explorer-visuals

The second set is a single command, `/allium-query`. Its stated job is short: it answers a blockchain data question with SQL run against Allium. A user who has such a question invokes the command, and the answer comes from a SQL query over Allium's data.

Three agents make up the third set, and they are called dashboard-builder, docs-expert and sql-expert.

Taken together, that is ten named items: six components, one command and three agents. The names line up with the work that the listing advertises. Running SQL appears in `/allium-query` and sql-expert, while charts and dashboards appear in explorer-visuals, dashboard-design and dashboard-builder. Two of the six components, bridge-analysis and dex-analysis, are named for a subject area of blockchain data, and the 135+ figure describes the chain coverage of the plugin as a whole.